A researcher building a lecture transcription tool has her bot inside a Zoom class with recording started, yet her code has no line that receives any sound.

One step remains. The raw-recording flow in the Zoom plugin's `meeting-sdk/linux` skill ends by subscribing to raw audio once `StartRawRecording()` has succeeded. The bot calls `GetAudioRawdataHelper()` and passes an audio delegate object to its `subscribe` method; in the skill's example that object is a `MyAudioDelegate`.

```cpp
SDKError record_err = record_ctrl->StartRawRecording();
if (record_err != SDKERR_SUCCESS) {
    throw std::runtime_error("start_raw_recording_failed");
}

GetAudioRawdataHelper()->subscribe(new MyAudioDelegate());
```

Order matters in this example: if recording fails to start, the exception is thrown and the subscription line is never reached. Here `record_ctrl` is the controller returned by `meeting_service->GetMeetingRecordingController()`. The raw audio that the Zoom Meeting SDK for Linux provides is PCM at 32kHz.